Batch input at $1.50 / MTok and batch output at $7.50 / MTok, where MTok means a million tokens, were the rates Anthropic published on October 8, 2024 for the model it then called its most intelligent to date. That model had a 200K context window. It was Claude 3.5 Sonnet, and the prices applied to queries sent through the Message Batches API.